**Worked example: diagnosing a scANVI label transfer**

A researcher uses the scvi-tools skill from Anthropic's bio-research plugin to map a new dataset (the query) onto a saved scANVI reference model, the model type that the skill's scArches guide loads for label transfer. scArches is a method for mapping query data to pre-trained reference models without full retraining.

The first obstacle is a gene mismatch: the query lists genes by symbol while the reference model uses Ensembl IDs. The guide's troubleshooting table traces this issue to different gene naming and resolves it by converting gene IDs (Ensembl ↔ Symbol), so the researcher converts the query's symbols and continues.

After fine-tuning the query model, the researcher collects predictions and a confidence score for each cell. In the guide's pipeline, `confidence_threshold` defaults to 0.5:

```python
adata_query.obs["predicted_cell_type"] = query_model.predict()
soft = query_model.predict(soft=True)
adata_query.obs["prediction_confidence"] = soft.max(axis=1)
adata_query.obs["confident"] = adata_query.obs["prediction_confidence"] >= confidence_threshold
```

Suppose many cells fall below the threshold. For a large number of low-confidence predictions, the table gives the cause as "Query has novel types", meaning new cell types, and the solution is to annotate those low-confidence cells manually.

Had the mapping itself been poor, the diagnosis would differ. The guide explains poor mapping by a query that is too different from the reference, and suggests considering retraining on the combined reference and query data. With both datasets concatenated into `adata_combined`, its retraining code for an scVI model is:

```python
scvi.model.SCVI.setup_anndata(
    adata_combined,
    layer="counts",
    batch_key="dataset"
)
new_model = scvi.model.SCVI(adata_combined, n_latent=30)
new_model.train(max_epochs=200)
```

The guide warns that this route doesn't preserve the reference exactly, though it may give better results.